An astronomer is frustrated with a file format her field uses and drafts a cleaner replacement. Since she feeds this data to AI tools over the Model Context Protocol (MCP), she considers proposing the new format to the MCP Scientific Computing Interest Group.

That proposal falls outside the group's scope. Defining unit systems, file formats or domain ontologies is excluded, because existing standards bodies and communities maintain them; her redesign belongs with whoever maintains the format. The group discusses how MCP interoperates with such standards, not how they should be designed. What it does take up is how MCP should relate to established domain formats, vocabularies and ontologies rather than re-inventing them. If she reframes her contribution as how MCP should work with the format astronomers already use, it fits, and she can raise it in #scientific-computing-ig on the MCP Contributors Discord.